**The cookbook's research agent already has a record_finding tool for notes, so I assumed session two would pick them up. Why would I need the memory tool as well?**

`record_finding` does not persist anything. In the Claude Cookbook context engineering example (March 20, 2026), this custom tool only appends text to a Python list that lives for one session:

```python
if name == "record_finding":
    finding = tool_input.get("finding", "")
    notes.append(finding)
    return f"Finding #{len(notes)} recorded (session-local)."
```

Its description tells the model the same thing: findings are held for the duration of the session only and are not persisted across sessions. Each call to `run_research_session` starts with an empty `notes` list. Carrying knowledge forward is the job of the Claude API memory tool (`memory_20250818`), which writes to external storage that your client implements and lets a later session read the notes back.